**`organization_role` on `platform_service_account_created`**

`organization_role` is a string field of the `platform_service_account_created` activity in the Claude API compliance feed (`GET /v1/compliance/activities`). It holds the organization role that the service account was created with, which is typically "admin" or "developer". Other values are possible: a role that the service does not recognize is recorded verbatim.